Custom Compose files and mounts need four edits to keep working after a Docker Compose upgrade of self-hosted Claude Managed Agents from 0.15.0 or earlier. The new release places its Compose files one level down, in `compose`, and uses other paths inside containers.

| Item | Old | New |
| --- | --- | --- |
| Relative path in your own Compose files (example) | `./bin` | `../bin` |
| Server's service in your own Compose files | `cma-onprem` | `cma-server` |
| Container path under `/etc` | `/etc/cma-onprem/` | `/etc/cma-server/` |
| Container path under `/run` | `/run/cma-onprem/` | `/run/cma-server/` |

The files to update are the new `.env`, `compose.config.yaml`, and Compose files, and skipping the work leaves the server unable to find your files.